The Messaging Framework section of guidelines generated by the Brand Voice plugin covers a company's value propositions, and the plugin's confidence scoring guide grades it on three levels. High requires value propositions that are documented in official materials and also used consistently in sales conversations. Medium applies when they are documented but not observed in practice, or observed but not documented. Low applies when they were extracted from a single pitch deck or a single call. Brand Voice is a Tribe AI plugin for Claude Cowork.